A chief information officer notices that the more her executives talk about AI, the longer her team's backlog grows. Anthropic's case study of World Wide Technology (WWT) records how that happened there. Since 2023, WWT's CEO has asked every executive to own a plan for growing AI in their part of the business, and about 50 leaders review progress every Monday morning. Requests for new tools therefore kept arriving faster than IT could build them. Sellers and sales operations, the people closest to the deal work, usually knew which tools would help, but building them fell to IT, whose list was already long. Some ideas never entered the queue, and as long as business teams waited on IT, the work behind each deal stayed manual.